**Decision guide: should a platform add linked billing?**

Linked billing is a Claude Platform feature that Anthropic released in beta on November 17, 2026. A third-party platform that offers Claude to its customers can use it to have Anthropic bill those customers directly for Claude API usage. The questions below match a platform's needs to what the feature provides.

**Do you want to avoid building billing?** With linked billing, your platform sends the requests and Anthropic bills the end customer. The approval flow and the billing are both hosted by Anthropic, which leaves no metering or invoicing for you to build. Anthropic lists a faster launch as the benefit.

**Do you need usage broken out by customer?** Three measures are available for each linked customer: request count, token usage and models used. You can read them in Console, or fetch them programmatically with the Usage and Cost Analytics API, which is also in beta.

**Do you want to pay for some usage yourself?** The payer is chosen on each request, and it can be either your platform or the end customer. You can pass Claude API costs to customers, or cover some features yourself by product or instance.

**How do you start?** Create an app in Console and follow the steps in the docs. Claude Platform customers can link their organization from any supported platform, and they can find platforms that offer linked billing on Claude Marketplace.